**Q: Beginner here. My Claude agent handles refund requests, but I don't ever want it sending the refund itself. Is a stern system prompt enough?**

Settle this through the tools you hand the agent. For a Claude agent that must never pay, Anthropic's advice has two parts. First, provide a tool that requests or queues a payment, so the refund waits until a person releases it. Second, provide no tool capable of moving money.

Prompt text still has a place: Anthropic's "Payments, account numbers, and financial records" system prompt block tells Claude to prepare the payment request and leave the release to a person. That block is guidance with no enforcement behind it, though, which is why the tool set matters. The queueing tool gives Claude a way to do the preparing.